**Sessions and memory gone for good: which step causes it?**

An administrator who wants to keep a Slack channel's Claude sessions and memory has one operation to avoid. That operation wipes both, and nothing reverses it afterward. It is the removal of the channel from Claude Tag, the product in which people mention Claude in Slack and get a reply in the thread. Claude Enterprise organizations that automate channels with the beta Claude Tag API need to plan for this loss before taking any channel out.